`claude mcp add-from-claude-desktop` and the `/import` command both hit the same limit in Claude Code when managed settings allow only MCP servers that plugins provide, which happens when `strictPluginOnlyCustomization` is `true` or a list that includes `mcp`. The first command reports each server you select as not imported and gives the plugin-only restriction as the reason. `/import` reports the restriction for every MCP server it tries to add, and it still imports the other items it found.